A Claude Enterprise organization reviewing a Plugin through the Claude API can read its naming (`name`, `display_name`, `description`), origin (`created_by`, `created_at`, `updated_at`, `owner`, `marketplace_id`) and versions (`manifest_version`, `latest_version_id`, `served_version_id`, `served_version_pinned`). A sample response also carries `reach`, `organization_installation_preference`, `organization_installation_preference_inherited`, a `content_scan` with `assessment`, `reason` and `status`, and `components`:

```json
"components": [
  {"description": "description", "name": "review-pr", "type": "skill"}
]
```

These fields make up the Plugin object, marked `type: "plugin"` with a `plugin_`-prefixed `id`, in the `data` array of List Plugins (`GET /v1/organizations/plugins`).